**Pressing keyboard combinations**

Combinations such as "alt+Tab", "ctrl+shift+Escape" and "ctrl+s" are expressed in the Claude Messages API's `computer` toolset as one string, with a plus sign joining the modifiers to the key. A single key can be pressed the same way, without a modifier. The string is placed in a `ComputerKeyInput`, which is the `input` of a `ComputerKeyToolUseBlock`, and the action that performs the press is named `key`.

```json
{ "text": "ctrl+shift+Escape" }
```